Excel is an optional rendering surface in the Claude for Legal dashboard template, to be used where it fits. The template, in Anthropic's claude-for-legal repository, names `tabular-review`, `renewal-tracker` and `entity-compliance`, along with anything the user will take into a meeting or share with a non-technical stakeholder. Excel output follows the existing Excel output spec and applies the formula-injection defense, which guards against attacker-controlled cell content running as a spreadsheet formula.